Logic that detects unfinished calls in a Claude API response should cover more than web search and web fetch. A call made through the MCP connector can also be left without a result when Claude invokes one of the application's client tools in the same turn. The check is the one used for `server_tool_use` blocks: find the call whose `id` has no corresponding result block in the response. For the MCP connector, the block to inspect is `mcp_tool_use`.